**Permission inheritance in Claude's Microsoft 365 connector**

Permission inheritance means that Claude mirrors each user's existing Microsoft 365 permissions when it works through the Microsoft 365 connector. A member can't reach anything through Claude that they couldn't already see directly in Microsoft 365. Access is also tied to the user's own requests: Claude goes to Microsoft 365 when the user asks, or when a scheduled task that the user set up needs it.